# How Claude Code identifies its provider

Claude Code can reach Claude models through seven routes, and the way you authenticate determines which features you can use. The Claude Code CLI works on all seven, so the choice of route affects the feature set and not whether the tool runs.

Two routes are defined by an account. A **Claude subscription** means signing in with a claude.ai account on the Pro, Max, Ultra, Team, or Enterprise plan. The **Anthropic Console** route means authenticating with an Anthropic API key, or signing in to a Console account without one.

Each of the other five has an environment variable that you set:

| Provider | Variable | What it is |
|---|---|---|
| Amazon Bedrock | `CLAUDE_CODE_USE_BEDROCK` | Claude models from the Amazon Bedrock model catalog |
| Claude Platform on AWS | `CLAUDE_CODE_USE_ANTHROPIC_AWS` | Bought through AWS Marketplace, but calls the Anthropic API |
| Google Cloud (Anthropic managed) | `CLAUDE_CODE_USE_ANTHROPIC_GOOGLE_CLOUD` | The Anthropic-operated Claude API, reached through your Google Cloud project |
| Google Cloud (Google managed) | `CLAUDE_CODE_USE_VERTEX` | Google-operated, part of Google Cloud's Agent Platform, formerly Vertex AI |
| Microsoft Foundry | `CLAUDE_CODE_USE_FOUNDRY` | Anthropic-operated |

The Mantle endpoint has its own variable, `CLAUDE_CODE_USE_MANTLE`, but it is not an eighth provider. Its feature availability is the same as Amazon Bedrock's.

AWS and Google Cloud each appear twice in the table. Knowing that a team is "on AWS" or "on Google Cloud" is therefore not enough to predict what Claude Code can do for them, and the variable they set settles which offering they use.